**Fallback behavior of `input_tagging: last_message`**

`input_tagging: last_message` makes the Claude apps gateway tag the `user` messages since Claude's last reply so that an Amazon Bedrock guardrail can evaluate them. If those messages hold no text to tag, the gateway tags the mid-conversation system messages since that reply instead. A tool call counts as a reply. The key sits in a Bedrock upstream's `guardrail` block and requires Claude Code v2.1.316 or later on the gateway server.